# From Raw Data to Formatting: A Sequence for a Market Sizing Slide

This sequence applies the guidance in `slide-templates.md`, the content mapping reference of the Pitch Agent's pitch-deck skill in Anthropic's `anthropics/financial-services` repository, to a case where the source data is both larger than the template and shaped differently.

**First, deal with the surplus.** When there is more data than the template accommodates, the reference suggests keeping the most relevant or recent data points, or summarizing and aggregating where appropriate. Footnotes can point to the additional available data. If the extra data is critical, the option is to recommend expanding the template.

**Next, convert the format.** Individual figures become a range by taking the minimum and maximum from the sources. A detailed breakdown becomes a summary category. Annual figures become a CAGR (compound annual growth rate) calculated from the endpoints. Absolute values become percentages by calculating share, and multiple sources become a consensus by applying a methodology.

**Then verify the mapping.** The Mapping Verification Checklist comes before formatting and covers Data Completeness, Data Accuracy, Logical Consistency and Source Attribution. Under Logical Consistency, totals and subtotals must sum correctly, comparisons must use consistent time periods, historical data must precede projected data, and included versus excluded segments must be coherent. Under Source Attribution, every data point must be traceable to a source, source names and publication years must be recorded, and special notes must have footnote numbers assigned.

**Last, move to formatting** once the checklist is complete.